**Q: What can I change to make a Claude Code project cheaper to run? Lots of my tasks are small.**

Match the resources to the work. In Claude Code Projects, currently in public beta, threads are the sessions Claude starts for each task, and every running thread draws on your plan. When a job doesn't call for the largest model, pick a smaller model or set a lower effort level for threads.

Two more levers are plain requests in the project conversation. Tell Claude to keep fewer threads running at the same time, or tell it to answer small questions directly without opening a thread. For example: "Run fewer threads at once, and answer quick questions here yourself." Check **Usage** in **Project settings** afterward to see token use by thread.